**Q: Am I locked into React and Lambda if I start a new project with riv2025-long-horizon-coding-agent-demo?**

You are not. The CLAUDE.md in that archived Anthropic repository tells Claude Code to suggest a default stack but accept any choice. The defaults are a React + Vite + Tailwind frontend and a Lambda + DynamoDB + CDK backend. A different stack may require changes to CI/CD workflows or IAM policies, and the file names three cases:

- A non-Vite frontend means updating the build step in `deploy-preview.yml`.
- A non-Lambda backend needs a new deploy workflow, because the existing `deploy-infrastructure.yml` assumes CDK + Lambda.
- A non-DynamoDB database may need VPC config in the CDK stack.

Claude Code is instructed to point out these adjustments when you pick a non-default option.